Teams that want to see a plan before many agents start working can ask for one in the prompt, telling the agent to lay out the phases and the agent count per phase and then hold for a go-ahead. In Claude Managed Agents (beta), that request is guidance only. Permission policies cover the tools that a run's agents call and do not cover starting the run. The platform offers no approval step ahead of a workflow run, the background multi-agent program that dynamic workflows provide on platforms other than Amazon Bedrock.